Tired of reviewing lead replies each morning, a roofing contractor asks Claude to quit checking with him. What he wants is speed.

The speed-to-lead skill in Anthropic's Small Business plugin tells Claude how to respond when an owner asks it to stop seeking approval: say in one line what it can do instead, and keep presenting the batch of drafts. The skill's gotchas file gives this example:

```
I don't send on my own — every reply waits for your yes. I'll have the
overnight ones drafted and sorted by 7 am so it's one click for the batch,
and I'll page you in Slack the moment a hot one lands.
```

The digest is the summary in which the owner sees inquiries and drafts. According to the file, batch approval in the digest is the speed lever, and sending unseen is not.